Step 4 (Compile) of the Claude Code Migration Kit dissolves into Step 3 (Translate everything) if the target language's typecheck is cheap, with TypeScript and Go as the named examples. In that case the typechecker runs inside every unit's loop instead of being batched. The kit's README states the underlying rule as "every referee has a price, and the price decides its position in the loop," where a referee is a check that grades the work, such as a typechecker.